Renee, an IT administrator at a publishing house, has set up the assistant's access for one editorial chat channel. Five more channels need the same setup, and she also wants to confirm that the chat service is linked.

Claude Code 2.1.334 lists two additions to Claude Tag admin settings that help. A Connected apps section at the top shows the Slack connection, with a button to manage it.

The second is a menu item, "Copy settings to…", on Slack workspace and channel pages. It shares the access bundles attached to that page with other workspaces and channels. Renee checks Connected apps first, then opens the editorial channel's page in Claude Tag admin settings and chooses "Copy settings to…" from the menu to share its bundles with the other five.